**The `{session_id}` template variable in `s3_uri`**

`{session_id}` is a template variable for the `s3_uri` field of S3 resources in Claude Managed Agents on Amazon Bedrock (beta API). Send those characters as written, and the service replaces them with the session's ID when the session is created. In an `s3_mount` URI it can be a folder name. In an `s3_object` URI, any name after the bucket can be exactly `{session_id}`, with no other text in that name.

```json
{
  "type": "s3_mount",
  "mount_as": "read_write",
  "mount_path": "/mnt/results",
  "region": "us-east-1",
  "s3_uri": "s3://my-bucket/runs/{session_id}/"
}
```